A podcast hosting company writes show notes from episode transcripts. Its backlog job still names Claude Sonnet 4.6, and the developer assumes an older version must be the cheaper way to clear years of episodes.

The backlog needs no immediate answers, so it belongs in the Message Batches API, which runs Messages requests asynchronously at half the standard price. The batch rates, per MTok (million tokens), run against the assumption. Claude Sonnet 4.6 costs $1.50 / MTok input and $7.50 / MTok output. Claude Sonnet 5.6, Sonnet 5.5 and Sonnet 5 each cost $1 / MTok input and $5 / MTok output.

For 20 million input tokens and 2 million output tokens, a batch costs $45 on Claude Sonnet 4.6 and $30 on Claude Sonnet 5.6. To switch, the developer sets `model` to `claude-sonnet-5-6` in each request's `params` object.